**`getMachiningTime` in Fusion**

`getMachiningTime` is the Fusion call that the Claude for Manufacturing plugin uses on its `quote-build` CAM path to obtain cycle time, reported per operation. The plugin's CAD adapter reference, `cad-adapter.md`, attaches a warning to it: the call ignores the tool-change time it is given. Passing a tool-change value therefore does not put it into the result, and the reference says to "add tool changes yourself."